`--trust-workspace false` on a self-hosted runner limits what a repository's settings can do as of Claude Code 2.1.323: they can no longer disable the user's hooks or turn plugins on or off. The changelog gives the same restriction for VS Code sessions in an untrusted folder.

```
--trust-workspace false
```